**How to roll out Claude Desktop for macOS through MDM**

These steps are for administrators on Claude Team or Enterprise plans, who can deploy Claude Desktop automatically and keep installations and updates under central control. The tool for the job is an MDM (mobile device management) solution, the system that an IT team uses to push software to managed computers.

1. **Download the installer package.** Choose the `.pkg` file, the standard macOS installer package. It is the format recommended for enterprise use.

2. **Use the Universal build for the whole fleet.** The Universal build is compatible with Intel Macs and with Apple Silicon Macs, and it supports all Mac hardware. Machines do not have to be sorted by processor before deployment.

3. **Upload the PKG to the MDM solution.** Jamf, Kandji and Microsoft Intune are the MDM products named for this deployment.

4. **Deploy to the target machines.** Pick the Macs that should receive Claude Desktop and send the package to them from the MDM.

5. **Configure the app.** Enterprise configuration is where an administrator sets how Claude Desktop behaves across the organization. The settings it covers include auto-updates, extensions and MCP servers, which are servers that use the Model Context Protocol open standard.

Deployment and configuration are separate jobs. Uploading and deploying the PKG puts the app on each Mac, and enterprise configuration then determines settings such as whether the app updates on its own.